**`/hooks` as a check for a hook that never runs**

`/hooks` is the Claude Code command that opens the hooks browser, which lists hooks under their events. When a hook is configured but never executes, type `/hooks` at the prompt and confirm that the hook appears under the correct event, such as `PreToolUse` or `Notification`. A hook defined in managed settings calls for a different step: check that the policy is in force instead.